# Design note: keeping an HTTP trace while a script captures an agent ID

**Context.** A Bash provisioning script calls `ant`, the Claude API's command-line interface, to create an agent (a beta resource under the `beta:` prefix) and stores the new ID in a variable. When a run fails, the maintainers want a record of what went over the wire.

**Decision.** Add the global `--debug` flag to the call and send stderr to a log file:

```bash
AGENT_ID=$(ant --debug beta:agents create \
  --name "My Agent" \
  --model '{id: claude-opus-5-6}' \
  --transform id --raw-output 2> create-agent.log)
```

**Why the variable stays clean.** Shell command substitution collects standard output only. The `--debug` trace is written to stderr, a separate stream, so `AGENT_ID` receives the unquoted ID that `--transform id --raw-output` extracts, and the trace lands in `create-agent.log`.

**What the log holds.** The flag is not tied to one endpoint: any `ant` command accepts it. It prints the exact HTTP request and the exact HTTP response, each with headers and body, and it redacts API keys. For this script, the log shows the request body that `ant` assembled from `--name` and `--model`, together with the response that came back from the API.

**Rejected option.** Merging the streams with `2>&1` inside the substitution would mix the HTTP trace into `AGENT_ID` and corrupt the value.

**Maintenance.** Before adding a field to the call, confirm the flag's name from the terminal. Appending `--help` to a subcommand lists its flags and parameters, while `ant --help` alone lists the API resources that the CLI exposes:

```bash
ant beta:agents create --help
ant --help
```